**Q: I'm reading the backend of the email-agent demo in anthropics/claude-agent-sdk-demos and see both a UIStateManager and a ComponentManager. They sound like the same thing. What's the difference?**

They cover different halves of the UI State and Components System. `UIStateManager` looks after the data side and has three duties: template discovery, hot reload and database operations. The templates are the UI state definitions that developers place in `agent/custom_scripts/ui-states/`. `ComponentManager` has a different responsibility, which is component instance management. An instance is what an action asks to have rendered when it returns an entry with an `instanceId`, a `componentId` and a `stateId`. So for questions about finding templates, reloading or database work, look at `UIStateManager`, and for instances, look at `ComponentManager`.